An online shop's back-office agent rewrites hundreds of product listings and publishes them through tools. Its developer wants one cleanup routine for every way a long answer can end: show whatever text exists, then run any pending tool calls.

That routine needs an exception. With Resumable Messages (Claude API beta, header `resumption-2026-10-08`), which continue a long assistant turn across requests, a response whose `stop_reason` is `refusal` has two restrictions.

First, don't run its tool calls, so nothing from that response gets published. Second, don't show the partial output of a block that was cut off. When a response stops inside a block, an app can normally display that output from `incomplete_content` or from the block's stream events. A `refusal` is the one stop excluded from that. Check for `refusal` before both the display step and the tool step.